Tomás builds internal reports for a university. He is adding columns that show which Slack channel and workspace a Claude setting traces back to when another workspace is involved, and he needs to know what the values will look like.

His data comes from the `anthropic_beta_claude_tag_slack_channels` data source of the Anthropic Terraform provider, which is in public beta. Under `items.sources`, the part that names the settings level each value comes from, the nested object `slack_grid_channel.slack` contains two read-only strings:

- `channel_id` is Slack's identifier for the channel. It starts with `C` or `G`, such as `C0456EFGH`.
- `workspace_id` is Slack's identifier for the workspace the channel is in. It starts with `T`, such as `T0123ABCD`.

Both are Slack's own identifiers. Tomás therefore lets the channel column accept either `C` or `G` as a first letter and expects `T` in the workspace column.